The Message Batches API, Anthropic's asynchronous batch processing service for Claude, was declared Generally Available on the Anthropic API in an update dated December 17, 2024. The same update said that customers using Claude in Amazon Bedrock could use batch inference and that batch predictions were available in preview on Google Cloud's Vertex AI.